If an agent in self-hosted Claude Managed Agents looks something up online or retrieves a page with the built-in web tools, the server makes no connection of its own to do so. That work is done by the inference provider, the service handling model calls, provided that it offers the tools. The two tools are web search and web fetch, and neither is active until the web tools are switched on in the server's settings.